Zero data retention (ZDR) applies in qualified form to two Claude Platform features: structured outputs, which make a response follow a JSON schema, and strict tool use, set with `strict: true` on tools. Under these terms, neither the prompts nor Claude's outputs are stored. The JSON schema is the one item that gets cached, and it is kept for up to 24 hours counted from its last use. Restrictions apply to Covered Models.